When a table of sales leads should let a user dial a contact from its row, two things are needed: a way to start the call and a way to keep the interface current. The partner-built Zoom plugin for Claude, in Anthropic's `knowledge-work-plugins` GitHub repository, names `zp-make-call` or a URI scheme launch for starting the Zoom Phone call, and a subscription to call status events for the UI updates. Its Zoom Phone skill titles this second scenario Click-to-Call from Lead Table.